**`--capacity` in the deployment recipes**

The `--capacity` flag caps how many sessions a Claude Code self-hosted runner handles at once. Anthropic's deployment recipes set `--capacity 4`, letting one container serve up to four concurrent sessions from the same locked owner. That gives no per-session container isolation. Before you connect the environment to production systems, run at `--capacity 1` with one container per session, or use on-demand runners, which additionally keep the environment secret off hosts that run sessions. Adding the Anthropic git proxy to a recipe also calls for `--capacity 1`. Self-hosted environments are a public beta on Team and Enterprise plans.